An implementer who thinks a merged Model Context Protocol (MCP) conformance test goes against the specification starts by filing an issue in the conformance repository that cites the specific spec text. Filing alone does not change the test's status. A conformance maintainer has to act before the test stops counting in SEP-1730 SDK tier assessments, and it stays out until resolution. The maintainer's action, as laid out in SEP-2484 (created 2026-03-27), is applying the `disputed` label.